An engineer at an online bookstore writes a script that assumes every sign-off on a security control has a logged event behind it. The script raises an error when it finds a sign-off dated earlier than anything in the log.

That assumption does not hold for the Compliance API. Its Activity Feed does not record every Security posture change. An attestation, which the Security posture endpoint returns in the `attestation` field of a control's entry, can be older than the feed's first activity for that security control. In rare cases, a change has no activity at all.

The script should treat a missing activity as a case to handle. Comparing the stored attestation activities with the endpoint's current results once a day finds what the bookstore's store of events lacks, including attestations with no activity.